**Loading an API key from `.env` before creating a Claude client**

To keep the Anthropic API key out of Python code, a developer can store it in a `.env` file:

```
ANTHROPIC_API_KEY=your_key_here
```

After `%pip install -qU anthropic python-dotenv`, calling `load_dotenv()` loads the environment variables, and the Anthropic Python SDK client is created with no arguments:

```python
import anthropic
from dotenv import load_dotenv

load_dotenv()
MODEL = "claude-sonnet-4-6"
client = anthropic.Anthropic()
```

This setup, with `claude-sonnet-4-6` as the model, opens the Claude Cookbook's November 24, 2025 recipe "Automatic context compaction", which needs SDK 0.74.1 or later on Python 3.11 or higher.